**Reference entries for the T. Rowe Price Claude deployment**

These entries cover names and terms from the expansion of Claude at the investment manager T. Rowe Price, announced with Anthropic on September 10, 2026.

**Ambition, stated.** T. Rowe Price says that it wants to lead the investment management industry in the way AI is applied. The ambition names three domains: investing, the running of the firm, and service to clients. It is the firm's own statement of what it hopes to achieve.

**Areas of use.** Within the investment process, Claude is put to work in three areas. They are research, multi-step processes, and tool building. Claude Cowork is the product used for research and for multi-step processes.

**Claude Code.** This is the Anthropic product that T. Rowe Price's developers use in the tool-building area. With it they build new tools and improve tools, and those tools support the firm's investment teams and its operating teams.

**Nolan, Peter.** Nolan is Head of Asset and Wealth Management at Anthropic. His comment on the deployment concerned where in the organization it began. "Most enterprise AI deployments start with the back office," he said. "T. Rowe Price started with the people who pick the securities." The generalization about most deployments is Nolan's own claim.

**Tool building.** Of the three areas of use, this is the one carried out by developers, and it is the one that relies on Claude Code.